Every winter a ski resort reuses last season's Slack channels for lift crews, and a script brings Claude into each one. This year three channels fail with `404` while the others succeed.

The script uses the Set Up Slack Channel request of the Claude Tag API, a beta for Claude Enterprise organizations. Before doing anything, that request confirms four things, and a `404` is the cue to inspect them in Slack:

1. The channel belongs to the workspace.
2. The channel hasn't been archived.
3. Claude's Slack app can see the channel.
4. The app is installed in the workspace. For a workspace that the organization owns through an Enterprise Grid, the installation must be on the Grid.

Channels left over from a past season make the second condition a likely suspect. These checks come ahead of the general `404` test of listing workspaces.